When the identity that created a Managed Agents deployment loses its access on Claude Models on Google Cloud (Anthropic managed), the scheduled runs continue. Each run goes ahead without a new check of the creator's permissions, because that check belongs to creation time. Anyone who wants the runs to end must act on the deployment itself and either pause it or archive it.